A property-management firm's maintenance-scheduling agents get their own tokens for a work-order tool. The firm steps back one release, having confirmed that the earlier one supports per-agent tokens too, and carries its settings over. The server still fails to start.

Supporting the feature does not mean supporting every field of it. In self-hosted Claude Managed Agents, workload authorization grants (beta) let the server get an OAuth access token for each agent that calls a protected MCP server, and they are configured under `agent_identity.wag`. A release that lacks `client_id` under that setting can't start if `client_id` is set.

So the operator checks whether the target release has `client_id` under `agent_identity.wag`. When it doesn't, `client_id` has to be left unset for the server to start. This differs from releases 0.17 and earlier, which lack grants entirely and can't start with `agent_identity.wag` set at all.